`dataset.csv` holds the data for the Promptfoo classification evaluation in Anthropic's claude-cookbooks repository, and it is the same data used in the tutorial notebook `guide.ipynb`. The file also defines a test, because the conditions of the evaluation change with each row. Conditions that are consistent across all test cases are handled separately, by a test defined in `promptfooconfig.yaml`.